Worried about nagging his users, Felix began designing a small state file that would record whether his CLI had already recommended its Claude Code plugin, so the message would print only once.

He can drop that design. His CLI recommends the plugin, listed in an official marketplace, by writing a `<claude-code-hint />` tag to stderr, and Claude Code does the rate limiting itself. It shows at most one plugin hint prompt per session. It prompts for a given plugin only once ever, whether the user accepted or declined. After 100 plugins have been prompted for on a machine, it stops prompting there.

Since each plugin gets a single prompt, Felix's CLI can write the tag on every invocation inside Claude Code without repeating the offer to anyone.